# Worked example: what can a roster agent fetch in Claude Managed Agents?

Consider a multiagent Claude Managed Agents session. The coordinator calls two roster agents directly, and all three enable `web_fetch`:

| Agent | `allowed_domains` | `max_content_tokens` |
|---|---|---|
| Coordinator | `example.com`, `arxiv.org` | 50000 |
| Docs reader | `docs.example.com` | not set |
| News reader | `example.org` | 20000 |

The governing rule is that the agent's lists, its callers' lists and the coordinator's current lists all bind a thread simultaneously. Allow-lists intersect and block-lists add up.

**Docs reader, `docs.example.com`.** The fetch is allowed by both lists. The coordinator's `example.com` includes its subdomains, and the reader names the host itself.

**Docs reader, `api.example.com` or `www.example.com`.** Both fail. The coordinator covers them, since `www.` is a subdomain like any other, but the reader's `docs.example.com` extends to neither siblings nor the parent domain.

**News reader, any URL.** Its allow-list shares nothing with the coordinator's, and a roster agent cannot widen access. The tool remains present, yet all calls end in `url_not_allowed`, which the tool description signals to the model.

**Content caps.** These are picked by precedence (own, then caller's, then coordinator's), not combined. The news reader's value is 20000, and the docs reader falls back to 50000. `user_location` on `web_search` resolves the same way, and a `{"type": "self"}` roster entry follows the coordinator.

**Repairing the news reader.** While the session is idle, update its tools to add `example.org`. That update changes the coordinator's lists, and every thread sees them from its next turn, so the news reader's list now overlaps. The roster agents' own lists do not change: they keep the values defined at session create.